**Planned example code for MCP file inputs**

Developers who want to see how a Model Context Protocol (MCP) host would invoke a file picker and perform value substitution are the audience for a planned sample host flow. It belongs to the reference implementations in scope for the File Uploads Working Group, next to data URI encoding and SDK types and helpers. The work depends on the draft proposal SEP-2356, and the descriptor at its center is named `FileInputDescriptor`.